The team behind a brewery's production assistant gave Claude its own `find_tools` function, backed by embeddings. It currently replies with a paragraph of pasted JSON schemas. The developer wants to know what the reply should look like so that the matches become real, callable tools.

This is a custom client-side tool search on the Claude API. When Claude calls `find_tools`, return a standard `tool_result` whose content array holds `tool_reference` blocks, one for each match:

```json
{
  "type": "tool_result",
  "tool_use_id": "toolu_your_tool_id",
  "content": [{ "type": "tool_reference", "tool_name": "log_fermentation_reading" }]
}
```

`tool_use_id` is the ID of Claude's call to the search function, and `tool_name` names the discovered tool. The API expands each reference into the full definition. For that to work, every referenced tool must be defined in the request's top-level `tools` parameter, normally with `defer_loading: true` so that it stays out of context until discovered.